**I've got a handful of passages and want the one closest in meaning to a question. What does a minimal Voyage AI version look like in Python?**

That task is semantic search, done as a nearest neighbor lookup in embedding space. Turn the passages and the question into vectors, score each passage, and keep the winner:

```python
import numpy as np
import voyageai

vo = voyageai.Client()  # reads VOYAGE_API_KEY

documents = [
    "Photosynthesis in plants converts light energy into glucose and produces essential oxygen.",
    "Shakespeare's works, like 'Hamlet' and 'A Midsummer Night's Dream,' endure in literature.",
]
query = "How do plants make oxygen?"

doc_embds = vo.embed(documents, model="voyage-4", input_type="document").embeddings
query_embd = vo.embed([query], model="voyage-4", input_type="query").embeddings[0]

similarities = np.dot(doc_embds, query_embd)
print(documents[np.argmax(similarities)])
```

The query is wrapped in a list, and `[0]` extracts its single vector. Voyage AI vectors have length 1, so `np.dot` gives cosine similarity, and `np.argmax` finds the position of the most relevant document.